`plan-pin-schedule` is the calendar component of the MakeBox for Pinterest plugin for Claude. It plans a Pinterest content calendar across days and boards, then schedules each approved Pin with MakeBox for Pinterest. It also manages the queue of scheduled Pins, where the available actions are to move, to cancel and to review results.